The last branch of the fast decision tree in the Zoom plugin's Meeting SDK React Native 5-Minute Preflight Runbook deals with random event behavior. It names two causes, both involving event listeners in a Zoom Meeting SDK app: listeners that were attached multiple times, and listeners that were detached too early. The runbook is part of the partner-built Zoom plugin for Claude.